**CMEK attach requirements on Claude Platform on AWS**

A customer-managed encryption key (CMEK) attaches to a workspace on Claude Platform on AWS only when both the key and the signed-in principal qualify. The key must be enabled, single-Region, and located in the same AWS account and region as the workspace. The principal you're signed in as needs three permissions on the key: `kms:DescribeKey`, `kms:Encrypt`, and `kms:Decrypt`.